**`resumption_token_unusable`**

`resumption_token_unusable` is a 400 `invalid_request_error` code from Resumable Messages, a Claude Platform beta. It means that the resumption token expired, the request is outside the token's scope, or the API can't use the token. If scope is the cause, send the request again from inside the scope. In the other cases, continue without a token: retry an earlier resuming request whose token hasn't expired, start again, or ask Claude to continue.